**Decision guide: claude-code-base-action or claude-code-action?**

Two GitHub repositories under the anthropics name are easy to confuse. One is anthropics/claude-code-base-action, home of the Claude Code Base Action, and the other is anthropics/claude-code-action, home of the Claude Code action and GitHub app. Four questions separate them.

**Do you only want to tag @claude in issues and PRs?** Use the Claude Code action and GitHub app at anthropics/claude-code-action, which offers that out of the box.

**Are you building your own workflow on Claude Code?** The Claude Code Base Action is made for this. It runs Claude Code within GitHub Actions workflows and supports any custom workflow built on top. As a thin wrapper, it installs Claude Code and runs it with the inputs you provide, and it enforces no trust boundaries itself. Making sure that the working directory and the prompt are trusted falls to you as the caller.

**Will the workflow process untrusted input?** Issues, pull requests from forks and external comments all count. In that case, choose `anthropics/claude-code-action` over the base action. It provides actor permission checks, it restores project configuration from the base ref in pull request contexts, and it is the supported path for those scenarios.

**Do you have a bug report or a patch for the base action?** Send it to anthropics/claude-code-action. The repository anthropics/claude-code-base-action is only an automated mirror of the `base-action` directory in that main repository, and it asks contributors not to submit pull requests or issues there.